# Writing a Model Allowlist for Requests That Reference Files API Uploads

Teams that let engineers change the Claude model in a config file can guard file-based features with an allowlist. These are the model IDs that the Files API supports:

```python
FILES_API_MODELS = {
    # Fable and Mythos
    "claude-fable-5-2", "claude-fable-5-1", "claude-fable-5",
    "claude-mythos-5-2", "claude-mythos-5-1", "claude-mythos-5",
    "claude-mythos-preview",
    # Opus
    "claude-opus-5-6", "claude-opus-5-5", "claude-opus-5",
    "claude-opus-4-8", "claude-opus-4-7", "claude-opus-4-6",
    "claude-opus-4-5-20251101",
    # Sonnet
    "claude-sonnet-5-6", "claude-sonnet-5-5", "claude-sonnet-5",
    "claude-sonnet-4-6",
    # Haiku
    "claude-haiku-5-5", "claude-haiku-4-5-20251001",
}
```

Two entries carry a date suffix, `claude-opus-4-5-20251101` and `claude-haiku-4-5-20251001`, and the rest do not.

Membership in the set is only the first test. A `file_id`, the identifier returned when a file is uploaded, works in a Messages request only when the chosen model supports that file's type. The second test therefore depends on what is being sent:

1. **Images.** Every current Claude model accepts them, so no further lookup is needed.
2. **PDFs.** Confirm model support in the PDF documentation.
3. **Other file types used with the code execution tool.** Confirm model support in that tool's documentation.

The guard can also validate where the ID is placed. The Messages API accepts a `file_id` in exactly three content block types: `document`, `image` and `container_upload`. An image reference has this shape:

```json
{
  "type": "image",
  "source": {
    "type": "file",
    "file_id": "file_011CPMxVD3fHLUhvTqtsQA5w"
  }
}
```